An administrator of a Claude Enterprise (claude.ai) organization might want a member to sign in to Claude afresh while keeping that member's place in the organization. A beta capability from November 5, 2026 fit that need: the member was signed out, remained a member, and could sign back in. It needed a beta header and did not end everything. This was the Admin API's "Sign a member out everywhere" capability.